**Q: Credential submitted through a provisioning link: does the compliance event say what kind it is and where it can be sent?**

Yes to both, though the host list is optional. The Compliance API (`GET /v1/compliance/activities`) records `ccr_agent_proxy_provisioning_link_submitted` when a teammate submits a credential through an agent proxy provisioning link, the one-time link generated by an organization owner. The activity includes these fields:

- `credential_type` is the kind of credential, for example `"bearer"` or `"basic"`.
- `host_constraint` is an optional array of the host name patterns the credential may be sent to.
- `credential_id` identifies the submitted credential.
- `link_id` identifies the provisioning link.
- `profile_id` names the agent proxy profile the credential was created in, such as `"capp_01HX..."`.

At this point the credential takes no traffic until an organization owner enables it.